**Q: Claude Code is terminal-only, right? I live in a JetBrains IDE and don't want to switch.**

No, the terminal is only one of five places where you can use Claude Code, Anthropic's agentic coding tool. JetBrains IDEs are on the list, so you can stay in the editor you prefer. The full set is:

- your terminal
- Visual Studio Code
- JetBrains IDEs
- the Claude Desktop app
- the web

Teammates who work in VS Code have an option too, and anyone who would rather not use an IDE or a command line can use Claude Code in the Claude Desktop app or on the web.